A cluster user spends an hour with the network team over `Package downloads are being blocked by network policy`, and they confirm that nothing is blocked. He has socat loaded from a cluster module.

The clue is in the terminal running `claude-science serve`, or in the output of `claude-science logs`: a line starting `[sandbox]` that says `sandboxed commands run without network access`. The Claude Science desktop app on Linux (closed; Claude Science is now in Claude) started, but its sandbox has no network. The sandbox runs socat only from system folders such as `/usr/bin`. It doesn't use a copy from conda, pixi, a cluster module or the home folder, even an approved one. Code that Claude runs therefore can't reach the internet. The fix is installing socat with the distribution's package command, or, without administrator access, asking the system administrator to install it for the whole system.